After a month of additions, the command that creates a wedding-planning app's agent runs to a dozen lines of backslash-continued flags. The developer would rather keep the whole definition as one document.

`ant`, the Anthropic CLI for the Claude API, accepts a complete request body on standard input, in JSON or YAML. Three delivery forms are suitable, because each has the body ready at the moment `ant` starts: a heredoc, a here-string (available in bash and zsh), or a file redirect.

```sh
ant beta:agents create < planner.yaml

ant beta:agents create <<<"$body"

ant beta:agents create <<'YAML'
name: Planner
model: claude-opus-5-6
YAML
```

Readiness matters because `ant` checks stdin once and waits at most 10 ms, so output from a still-running command is not a safe way to feed it. A here-string can put the body in a temp file, which makes it unsuitable when a required field holds a secret.